**Q: To keep config simple I was going to accept any `aud` on our auth hostname for Claude Tag tokens, treated as a plain string. Any problem?**

A: Two problems. First, the `aud` (audience) claim of a Claude Tag identity token is a JSON array with one element, not a bare string. With `https://auth.example.com` entered as the **Issuer URL**, it looks like this:

```json
"aud": ["https://auth.example.com"]
```

Second, your authorization server should accept only the exact audience value, not any address on your host. To get that value right, copy it from the **Audience** row of the **Set your authorization server to accept these values** card in the console rather than typing it into your verifier.